**Design note: where a masked secret can travel in Claude Code's sandbox**

In Claude Code's `sandbox.credentials.envVars`, a denied variable is simply absent from the environment that sandboxed commands start with. A masked variable holds a per-session sentinel (a placeholder), and the sandbox proxy puts the real value into outbound requests, which is how `gh` and `npm` continue to authenticate. Masking therefore raises a question that denial doesn't: which requests may receive the real value? Three controls answer it.

*By host.* The `injectHosts` field on a `mask` entry lists the hosts where substitution can happen, and `sandbox.network.allowedDomains` must allow each one too. Omit the field and most variables' real values can go to any allowed host. The comparison disregards ports. An IPv6 destination is given as the bare compressed address, `"::1"` for example, without brackets.

*By transport.* `sandbox.credentials.allowPlaintextInject` is `false` by default, which confines substitution to TLS-terminated HTTPS. Setting it to `true`, possible only in user or managed settings, adds plain HTTP. There the credential crosses the network in cleartext to an upstream whose identity is unverified, so the option is meant for trusted test networks.

*By AWS operation.* When masked variables form an AWS credential pair in `sandbox.credentials.awsPairs`, the proxy can re-sign requests for the hosts in the access key ID entry's `injectHosts`. If the pair sets `sessionTokenVar`, re-signed requests carry the real token as `x-amz-security-token`. STS and IAM are held tighter, because their calls can return credentials that the sandbox can't mask. Only `GetCallerIdentity` is re-signed until the exact host name, such as `sts.us-east-1.amazonaws.com`, appears in that list. A list you set replaces the default, so it must retain the key's other hosts.